Hannah leads a small team that builds scheduling software on top of Zoom. In a planning meeting, a colleague proposes simplifying the system: now that they can query Zoom data in a new way, they could delete the part that receives event notifications from Zoom.

She should push back on that plan. The notifications arrive through webhooks, which are messages sent to an app when something happens, and the new query option is GraphQL. The Zoom plugin for Claude, a partner-built plugin in the anthropics/knowledge-work-plugins repository, addresses this in its GraphQL guidance. Among the pitfalls seen in forum threads it lists "Assuming GraphQL replaces webhooks. It does not." The guidance describes GraphQL as an alternative query surface. Hannah's team can consider it for fetching data, but their webhook handling should stay in place.